**One request, more than one beta**

The developer of a moving company's booking assistant read that only one beta name is allowed for remote servers. Taking that as one beta per request, they planned two separate code paths, one for each pre-release capability.

The limit is narrower. It applies to the MCP connector (beta), which connects the Claude API's Messages API to remote Model Context Protocol (MCP) servers: choose one header starting with `mcp-client` that your platform accepts. Betas for other features go in the same request. Over HTTP, put all the names in the `anthropic-beta` header with commas between them:

```
anthropic-beta: mcp-client-2026-09-15,inline-tools-2026-09-15
```

With the Python SDK, list them in the `betas` argument of `client.beta.messages.create`:

```python
betas=["mcp-client-2026-09-15", "inline-tools-2026-09-15"]
```

Here the second name allows an MCP server to be added mid-conversation. A second `mcp-client` name doesn't belong in the list, and pairing one with `mcp-client-2026-11-21` returns a 400 error.